Compare two agents that each process a queue of issues on Claude Managed Agents (beta). The first writes a short answer to each issue, and the second produces a pull request for each one. The short answers need only `user.message`. Each pull request is a deliverable in its own right, so its session receives an outcome, meaning a definition of done with a rubric, sent as `user.define_outcome`.